Mei, a storage engineer, notices that the company-owned bucket connected to Claude has stopped growing, though its older objects are still there. A teammate archived a workspace the week before.

The bucket is registered as External Storage, and the symptom fits draining. The Claude Compliance API records `org_external_storage_draining` when the workspace update or archive that detached the storage leaves no workspace using it. Once that detach takes effect, no new data goes to the bucket. Data already in the bucket is kept until it expires.

She confirms the cause by filtering the activities endpoint:

```http
GET /v1/compliance/activities?activity_types[]=org_external_storage_draining
```

Draining is a different event from deletion, which the Compliance API records as `org_external_storage_deleted`.